**Lusha in the Claude Marketplace: An Overview**

Lusha is a plugin in the Claude marketplace for finding and enriching B2B (business-to-business) contacts and companies. As Lusha's listing describes it, a user asks Claude for a contact, and Lusha returns that person's verified business email, direct dial and company details, together with dated buying signals.

The listing calls Lusha a business contacts database and sales intelligence platform and gives three figures for its size: 515M+ verified contacts, 29M+ companies and 26 dated buying signal types.

A buying signal is an event at a company or in a person's career that can help a user decide when to get in touch. The listing names five kinds that the plugin can spot:

- funding rounds
- hiring surges
- headcount changes
- job changes
- leadership moves

Every signal carries a date, and the purpose of the date is timing: it lets the user reach out at the right moment. A contact result therefore shows both how to reach a person and when something relevant happened.

Four groups make up the audience that the listing says Lusha is built for, namely sales, marketing, RevOps (revenue operations) and recruiting. Lusha also positions itself against other products, calling itself "A modern alternative to Apollo, ZoomInfo, Clay, RocketReach, Clearbit and Cognism." That comparison, like the database figures, is Lusha's own claim.